**Got a warning on my Claude account. Where's the help for that?**

Look in the Safeguards collection of the Claude Help Center, which handles account and enforcement matters for Claude users. The article you want is "Safeguards warnings and appeals", and as the title says, it takes in both the warnings and the subject of appealing.

Two neighboring account topics are filed in that collection as well. "Identity verification on Claude" is the article for questions about verifying who you are on Claude. "Creating a new account after deletion" is the one to read when a previous account has been deleted and you want to know about opening another.